`granted_at`, the timestamp of when access was granted, is the sort key for the List project collaborators endpoint of the Claude Compliance API (`GET /v1/compliance/apps/projects/{project_id}/collaborators`). The `data` array lists collaborators chronologically by this field. If two entries have the same `granted_at` value, the tie is broken by the UUID of the underlying role assignment.